**Q: Custom tool finished running on my side. How do I hand the output back to the Managed Agents session? Python.**

Send a `user.custom_tool_result` event to the Claude Managed Agents session through the Python SDK's `client.beta.sessions.events.send`:

```python
def send_result(custom_tool_use_id, result):
    client.beta.sessions.events.send(
        session_id=session.id,
        events=[
            {
                "type": "user.custom_tool_result",
                "custom_tool_use_id": custom_tool_use_id,
                "content": [{"type": "text", "text": json.dumps(result)}],
            }
        ],
    )
```

The value of `custom_tool_use_id` is the `id` of the `agent.custom_tool_use` event that you are answering, which ties the output to the right call. The result travels in a text content block, so this helper serializes the Python dict with `json.dumps`. Once the result is posted, the session leaves its `requires_action` pause and resumes.